The `config-guide` skill, the reference guide for configuring @Claude in the claude-tag-troubleshoot plugin, says of itself that it is currently written for the Slack surface. The frontmatter at the top of its `SKILL.md` file names a single allowed tool, `Read`:

```yaml
allowed-tools: Read
```